The `claude_code_self_hosted_runner_session_init_duration_seconds` metric shows how long session starts take on Claude Code self-hosted runners (public beta on Team and Enterprise plans). Watch it when sessions need minutes to start or resume. One cause is a fresh clone: if each runner begins on an empty disk and has no `checkout` hook, it clones the session's repositories anew before launching Claude Code. Resuming a session on an empty disk means waiting for that clone again.